Having just watched Claude diagnose a replayed incident, a payments backend developer is tempted to save time by telling it the real cause in the same conversation and asking it to score itself.

The replay protocol in Anthropic's On-Call Kit (`eval/replay.md`) forbids that. The session that produced a diagnosis never grades it, and the kit's stated reason is that "it believed the diagnosis when it wrote it." Grading runs in a separate session or a subagent that receives only three things: the blinded input (what was knowable at detection time), the diagnosis as posted, and what actually happened.

The grader is also prompted skeptically, with wording such as "find the reason this grade should be lower." Its verdict is not the last word, because a human confirms the final grades.